The pre-built self-hosted sandbox workers for Claude Managed Agents ship in the `ant` CLI and in the Python, TypeScript, and Go SDKs, but none of them supports Claude Models on Google Cloud (Anthropic managed). Self-hosted sandboxes (beta) are still available on the platform. To use them, implement your own worker that calls the Environments Work endpoints directly, and give it the IAM roles and permissions required for environments.